**Short answers for Claude Enterprise administrators on zero data retention**

Zero data retention (ZDR) is an arrangement under which customer prompts and responses are not stored at rest after a response is returned, except to comply with law or combat misuse.

**Can Claude Code used through Claude Enterprise run under ZDR?**
Yes, through an offering named ZDR for Claude Code on Claude Enterprise. It is distinct from the Legacy ZDR arrangement for the Claude API.

**Does it apply as soon as the organization starts using Claude Code?**
It applies once Anthropic has enabled it for the organization.

**Where are the disabled features and the enablement steps listed?**
Both appear at code.claude.com/docs/en/zero-data-retention.

**A partner team runs Claude Code on pay-as-you-go API keys from a Commercial organization. Should they follow that page too?**
No. Its audience is Claude Enterprise organizations alone. The partner team's coverage depends on whether their organization has Legacy ZDR for the Claude API, and that page does not describe that arrangement.

**With ZDR enabled, is every kind of Claude Code data covered?**
There is an exception tied to one setting. When metrics logging is enabled in Claude Code, productivity data, usage statistics for example, is exempted from ZDR and may be retained.

**What about Claude for Excel?**
Claude for Excel does not support zero data retention, because it is not currently ZDR-eligible.